One question in a long garden pest-control chat gets declined, and the app's loop does what it always does: it stores the latest response ID and attaches the customer's next message to it.

That loop needs a branch. The app uses message threads, a beta on the Claude Messages API (header `message-threads-2026-08-12` on every request) that keeps the conversation on the server and links turns by response `id`. After a response with `stop_reason: "refusal"`, the thread should not be continued. A thread is append-only, so the turn that led to the refusal can't be edited there.

Edit the app's own copy of the conversation instead, either dropping that turn or rephrasing it. Send the result as a new request with `system`, `tools` and `"thread": {"type": "create"}`. A developer who uses the SDK's thread helper gets this handling from the helper.